Which parameters can differ between the first and second request of a paginated list in Claude Managed Agents (beta)? Filters can, and so can `limit`. The sort direction cannot: where an endpoint supports `order`, a cursor issued for `desc` fails with a 400 if it is sent with `asc`, and the reverse fails too. The direction is encoded in the opaque cursor itself, the `next_page` or `prev_page` value that goes into the `page` query parameter.